The Epiq Access plugin for Claude applies the same permissions and controls as the Epiq Access platform, according to its listing on the Claude marketplace. The listing presents this as the way the plugin ensures data security and governance, in the sentence "Ensure data security and governance with the same Epiq Access permissions and controls." It also describes the plugin's access to the platform as secure and identity-aware.